**Worked example: from option names to an implicit disabling combination**

This hypothetical case follows the Configuration Interaction Audit, stage 3 of the Claude Security plugin's attack-surface-analysis skill. Suppose a program has two options, A and B, each reasonable alone, and neither describes itself as a switch for turning authentication off.

**Normalizing.** Suppose A also has an alias, a negated form and a deprecated name. Claude maps all of them onto the one internal state variable they set, because interactions occur between internal variables. The record for A lists its user-facing names, internal variable, type, default value, validation applied and read sites. B receives the same treatment.

**Resolution order.** Claude next records how values are settled: precedence across sources, last-write-wins rules, includes, conditional configuration blocks and reload semantics. If A is a security-relevant setting and an included file can silently override it later, that path counts as an interaction site.

**Classification.** Suppose that with both options set, the authentication check still executes but has become trivially true, that neither value does this alone, and that nothing rejects, warns about or documents the pair. The audit calls this running vacuously, one of three outcomes that define an implicit disabling combination. In the other two, the security-relevant feature does not run at all or is bypassed by an alternate path.

**Attribution.** Had the operator misconfigured one option, the audit would regard that as operator error. Two individually reasonable values that silently disable enforcement together are a product defect, since an operator cannot be expected to know how every option crosses with every other. The report maps the internal variables back to the user-facing names of A and B.